**Setting Claude's response language and file picker behavior**

A user who wants Claude Code to answer in Japanese, or in another chosen language, got a setting for it on January 7, 2026, in version 2.1.0. That release also allowed the @-mention file picker's behavior to be controlled for each project, through `respectGitignore` in `settings.json`. The response language is configured with the setting named `language`.

```
language: "japanese"
```